The customer list at Ingrid's cycling tour company has grown messy. She suspects some travelers were entered twice, and others were saved without any address to write to. She wants a list of the problem entries before she tidies up.

Windsor.ai for CRM, a Claude marketplace plugin that reports on and updates customer relationship management (CRM) systems through Windsor.ai, includes a slash command intended for CRM cleanup:

```
/duplicate-contacts
```

It lists two groups. The first is contacts that share an email or a phone number, which is where Ingrid's double entries would appear if they have either detail in common. The second is contacts with no email, which captures the travelers she cannot write to. With both groups in front of her, she can decide what to fix.